The review-reputation skill's example, from Anthropic's small-business plugin, asks the owner a question before drafting any win-back outreach to customers who have gone quiet: "What's on the table for a win-back?" It offers three choices: something like a discount or a free check-up, a straight personal note with no offer, or a call from the owner. In the Okonkwo Mechanical example, nothing is drafted until the owner says so, and nothing sends until he approves each message.